# Questions and Answers on `k12-check-for-understanding`

**What does the skill make?**
`k12-check-for-understanding`, one of the skills in Anthropic's anthropics/k12-teacher-skills repository on GitHub, makes a Check for Understanding (CFU) for a math standard or topic. The teacher may be about to teach the material or may have just taught it. The output is 1–3 targeted formative items plus a teacher guide. The distractors (incorrect choices) are drawn from documented student misconceptions, and the guide sends each likely response to a specific next instructional step.

**Can it write or adapt the lesson too?**
No. Creating a lesson is the job of `k12-lesson-plan-creation`, which supplies its own exit ticket. Tiering a lesson belongs to `k12-lesson-differentiation`, and preparing a teacher to teach one belongs to `k12-lesson-prep`.

**Why might it ask for the grade?**
A topic such as "fractions" appears across several grades, and the standard determines the number values, the representations and what counts as on-grade. The skill therefore has Claude ask for the grade before grounding in the standard, but only when the grade is not stated or inferable.

**What if the Learning Commons Knowledge Graph is not connected?**
The Knowledge Graph is a connector that supplies academic standards. Without it, Claude is told to work from the standard as it knows it and to add this footer to the teacher guide: "The standard, progression, and common errors here reflect general best practice." Nothing is said about what was or wasn't retrieved.

**May Claude add citations to fill the gap?**
It may not. The skill prohibits invented Knowledge Graph citations and any citation of research that Claude hasn't seen.